Porting a pet-adoption aggregator from Python to TypeScript, a developer reaches the wrapper that logs each browser action and wonders how its signature and imports should look.

The browser toolset in Anthropic's TypeScript SDK (beta) expects a driver subclass that declares `protected override async execute` and awaits `super.execute`:

```typescript
import type { BetaToolsetCallContext } from "@anthropic-ai/sdk/helpers/beta/toolsets";
import type {
  BetaBrowserMemberInput,
  BetaBrowserMemberName
} from "@anthropic-ai/sdk/resources/beta";

class LoggedBrowser extends MyBrowser {
  protected override async execute(
    ctx: BetaToolsetCallContext,
    name: BetaBrowserMemberName,
    input: BetaBrowserMemberInput
  ) {
    const result = await super.execute(ctx, name, input);
    log.info(`${ctx.toolUse?.id ?? "-"} ${name}`);
    return result;
  }
}
```

`MyBrowser` is your own driver, the class that operates the browser. The context type and the two member types come from different import paths. `ctx.toolUse?.id ?? "-"` reads the call ID and falls back to a dash. With `execute` overridden, the SDK treats every member as implemented, so switch off the ones you can't serve through `configs`.